**Q: At the top tier of Anthropic's Zero Trust guidance for agents, hardware attestation covers calls between our own production services too, not just calls from the agents. Have I got that right?**

Yes. The Advanced tier for service authentication in Anthropic's guide "Zero Trust for AI agents" is hardware-bound credentials with attested issuance, and it roots every service-to-service call in attested hardware, explicitly including calls between production services. The other half of the requirement is binding authentication material to hardware identity so that credentials cannot be exfiltrated from a compromised host. The guide describes Advanced as aspirational for most organizations, but as the baseline for those with high-risk deployments or stringent regulatory requirements.